**Error: "The block is bound to a different conversation" (Claude API)**

This 400 error means a replayed thinking block no longer matches the conversation prefix (system prompt, tools and earlier messages) that produced it. On Claude Sonnet 5.5 the message reads:

```
messages.1.content.0: Invalid `signature` in `thinking` block. The block is bound to a different conversation. Remove the block, or set `thinking.block_binding.prefix_mismatch_behavior` to "drop_block". Content before this block differs from when it was created, first at `messages.0.content.0`.
```

The final path identifies where the content first differs. Two fixes are offered: remove the block, or switch to `"drop_block"` (set with the `thinking-binding-controls-2026-08-01` beta header). Either fix leaves Claude Sonnet 5.5 without that earlier reasoning.